Claude Platform on AWS is the AWS choice for offering customers Enterprise Frontier Safeguards (EFS) with a model that is not in the Claude Fable family. Its EFS support for customer traffic is given as all models, in beta on the Messages API. The other AWS option, Amazon Bedrock (bedrock-runtime), names just Claude Fable 5.2, Claude Fable 5.1 and Claude Fable 5. EFS here means letting a company's eligible customers use supported models while the company or the customer holds the bucket with their safety data.